**Q: If I only have Slack's own ID for a channel, I can still check whether it's set up for Claude Tag without paging through everything, right?**

Yes. In the Claude Tag beta API, the List Slack Channels endpoint, `GET /v1/organizations/claude_tag/slack_channels`, normally lists the set-up channels of one Slack workspace. Pass `slack_channel_id` as well, and the request looks up a single channel by its Slack identifiers. When the channel is set up, `data` holds that channel. When it is not set up, `data` comes back empty. The `limit` and `page` parameters are ignored on such a lookup, so there is no reason to send them.